**Decision guide: which Descope plugin skill fits a building task**

The Descope plugin in the Claude marketplace includes the skills `auth-review`, `auth0-to-descope`, `azure-ad-b2c-to-descope`, `descope-auth`, `descope-byos-builder` and `descope-fga-schema`. The last three concern building with Descope, and the nature of the task points to one of them.

**Is the task to add authentication to an application?** Choose `descope-auth`. This skill integrates Descope authentication and applies when implementing login, signup, OAuth, SSO (single sign-on) or MFA (multi-factor authentication). It also applies to passwordless authentication, for which it names OTP (one-time passwords), Magic Link and Passkeys. It detects the application's framework and gives guidance targeted to it.

**Is the task a custom React interface over a Descope flow?** Choose `descope-byos-builder`. BYOS stands for "Bring Your Own Screen", meaning custom UI built on top of a Descope flow. The skill reads the flow's JSON, and the route depends on one condition. With the Descope MCP (Model Context Protocol) Server connected, the JSON comes through the server; without that connection, it comes from Console exports.

**Is the task about an authorization schema?** Choose `descope-fga-schema`. It authors, edits or applies a Descope FGA (fine-grained authorization) schema in the ReBAC/ABAC DSL, a domain-specific language for relationship-based and attribute-based access control. Requests that fit include creating a new schema, modifying an existing one, and adding types, relations, permissions or conditions.

The other three skills serve different purposes: one reviews security, and two address migration to Descope.